After an afternoon of meetings, Priya returns to a terminal session and finds that Claude's dangerous deletes are now refused on the spot. Earlier in the day, each one had waited for her answer.

Her session runs in Claude Code's `auto` mode, and `bypassPermissions` mode behaves the same way here. On v2.1.281 and later, the terminal prompt for a critical-path removal, such as `rm -rf ~`, can show a two-minute countdown that ends in a denial. Once three of these prompts have run out unanswered in a session, Claude Code stops showing them and immediately denies the removals it would have prompted for.

Priya doesn't need to restart anything. Sending a new message starts the count over. For the commands already denied, she can read each one in full and run it in her shell if she wants it done.